The copilot-kit-ag-ui quickstart in anthropics/claude-quickstarts has no code of its own for bridging Claude Managed Agents to AG-UI, the protocol that carries its chat events. That job has several parts: pairing each managed session with one AG-UI thread, streaming event deltas as live text previews, reporting thinking as `REASONING_*` events and tool activity as `TOOL_CALL_*` events, interrupting on disconnect, and capping the time that a turn may take. All of these are handled by the upstream adapter published on npm as `@ag-ui/claude-managed-agents`.